**Skipping home-made file and shell tools**

Amara writes internal software for a publishing house. For an assistant that cleans up manuscript files, she has started drafting her own helpers: one to read a file, one to write a file, one to run a shell command. It feels like work somebody must already have done.

For a managed agent on Claude Platform (an agent loop that Anthropic runs on its own infrastructure), the agent toolset covers this. It is Anthropic's bundled set of file, bash and web tools, so for a task like hers Amara defines no tools herself. She enables it with one entry in the agent's `tools` array, shown here in the Python SDK:

```python
import anthropic

client = anthropic.Anthropic()

agent = client.beta.agents.create(
    name="Manuscript Cleaner",
    model="claude-opus-5",
    system="You tidy manuscript files.",
    tools=[
        {"type": "agent_toolset_20260401", "default_config": {"enabled": True}}
    ],
)
```

The toolset's type string is exactly `agent_toolset_20260401`.